# Briefing: attribution in the enterprise-search plugin

**Where the rules live.** The file `enterprise-search/skills/knowledge-synthesis/SKILL.md` in Anthropic's GitHub repository anthropics/knowledge-work-plugins defines the knowledge-synthesis skill, whose frontmatter sets `user-invocable: false`. The skill merges search results from multiple sources into coherent, deduplicated and attributed answers. It also scores confidence by freshness and authority and summarizes large result sets.

**The core requirement.** Each claim in a synthesized answer must be attributable to a source. The skill prescribes two formats. Direct references are cited inline:

```
Sarah confirmed the REST approach in her email on Wednesday.
The design doc was updated to reflect this (~~cloud storage: "API Design Doc v3").
```

For completeness, the answer then ends with a "Sources:" list containing entries such as:

```
- ~~email: "API Decision" from Sarah Chen (Jan 15) — formal confirmation
```

**What a citation contains.** Claude always names the type of tool a result came from, using the plugin's placeholders such as ~~chat, ~~email and ~~cloud storage. It includes the specific location (channel, folder or thread) and the date or relative time. The author is added when relevant, and document or thread titles are added when available. Three types carry their own rule: the channel name for ~~chat, the subject line and sender for ~~email, and the document title for ~~cloud storage.

**What stays separate.** Deduplication has limits. Claude does not merge results when one topic produced different conclusions, when different people held different viewpoints, when different time periods are represented, or when information evolved meaningfully from one source to another, as between v1 and v2 of a decision. Such results remain distinct items in the answer.